Kenji, a student building a tutoring bot, wants to watch a conversation get saved to Redis and resumed before he writes any storage code of his own.

The Claude Agent SDK for TypeScript repository, `anthropics/claude-agent-sdk-typescript`, has a runnable example of a Redis `SessionStore`, an adapter that keeps session transcripts in a backend. He can try it in stages:

```bash
cd examples/session-stores/redis
npm install                # or: bun install
npm test                   # mock-backed unit tests, no Redis needed

docker run -d -p 6379:6379 redis:7-alpine
SESSION_STORE_REDIS_URL=redis://localhost:6379/0 npm run test:live

SESSION_STORE_REDIS_URL=redis://localhost:6379/0 npm run demo
```

`npm run test:live` runs the conformance tests against the real Redis backend. `npm run demo` is the step Kenji is after: an end-to-end `query()` plus resume round-trip, which requires `ANTHROPIC_API_KEY`. The S3 and Postgres examples follow the same pattern, and the header of each `demo.ts` gives the matching `docker run` command and environment variables. All three are reference code, not production code.